**Java builders for async tools in the Claude SDK**

`ToolUnion.ofWaitTool20261101(...)` wraps the wait tool for the `tools` list in the Claude Java SDK. The wait tool belongs to async tools, where a slow call gets a running result first and its final result later. `maxWaitSeconds` is passed `600L` here. `ToolResultBlockParam.Status.RUNNING` is passed to `.status(...)` on `ToolResultBlockParam.builder()`, and `maxRetries(10)` on the client builder allows 10 retries.

```java
AnthropicOkHttpClient.builder().fromEnv().maxRetries(10).build()

ToolUnion.ofWaitTool20261101(WaitTool20261101.builder().maxWaitSeconds(600L).build())

// on ToolResultBlockParam.builder()
.status(ToolResultBlockParam.Status.RUNNING)
```